`thread` is the Claude API request field that configures a message thread, the mechanism that lets calls after a conversation's first send only new messages. A thread comes with rules of its own: it holds certain request fields fixed, it does not support some features, and it has its own errors. An SDK helper exists for threads. The shape of the `thread` field should be taken from Anthropic's Message Threads documentation and never improvised. Since a helper or tool runner can add `thread` by itself, inspect a request as it was actually sent to learn whether a thread is already in use.